**Fields missing from a request that raised no error**

A resource comes back from the Claude API lacking the settings that a script piped in, yet nothing failed and no warning appeared. This is a missed stdin body in the `ant` CLI. When the data hasn't arrived within the 10 ms that `ant` waits, stdin goes unread. An error usually follows only if a required field is absent; otherwise `ant` proceeds without the body. A clean run therefore can't be taken as confirmation that the body arrived. Supplying it in a form that is ready at startup (a heredoc, `< file`, or `<<<"$body"` in bash and zsh) avoids the race.